**Q: Just give me a working curl for listing org API keys on the Claude API. Do I need the version header?**

This call hits the List API Keys endpoint, `GET /v1/organizations/api_keys`, from the beta organization section of the Claude API reference:

```bash
curl https://api.anthropic.com/v1/organizations/api_keys \
    -H 'anthropic-version: 2026-10-21' \
    -H "Authorization: Bearer $ANTHROPIC_API_KEY"
```

The `anthropic-version` header is optional for this endpoint; the example sets it to `2026-10-21`. The credential goes in the `Authorization` header as a Bearer token, read here from the `ANTHROPIC_API_KEY` environment variable. No query parameters are needed, because all of them are optional. A successful request returns status 200 with a JSON body containing `data`, `first_id`, `has_more` and `last_id`.